A product manager asks Claude Code to publish an artifact, and the request is refused even though he signed in earlier that day. The message reads:

```text
Artifacts need a claude.ai login. Run /login and select "Claude account with subscription", then retry — the "Anthropic Console account" option does not provide claude.ai credentials.
```

That is one form of the error Claude Code gives when it refuses an artifact publish or read because the session has no claude.ai login it can use for artifacts. He had picked "Anthropic Console account" at sign-in, and that option doesn't supply claude.ai credentials.

He runs `/login`, selects **Claude account with subscription**, and retries the publish. Artifacts have further requirements beyond the login, such as plan, model provider, and organization policy.